A Vite-based React app that embeds Zoom meetings has to know where its auth server is and which SDK key to use. The `zoom-meeting-sdk-web` skill, part of the partner-built Zoom plugin in Anthropic's knowledge-work-plugins repository, keeps these two values in `.env.local` and reads them through `import.meta.env`:

```tsx
const authEndpoint = import.meta.env.VITE_AUTH_ENDPOINT;
const sdkKey = import.meta.env.VITE_SDK_KEY;
```

In the skill's template the server address is `http://YOUR_AUTH_SERVER_HOST:4000`, stored as `VITE_AUTH_ENDPOINT`, while the placeholder `your_sdk_key` is stored as `VITE_SDK_KEY`.